Users of Hannah's project dashboard complain that after handing a task to the AI, they stare at a spinner with no idea whether anything is happening. As the front-end developer, she has considered faking a progress bar.

Claude Managed Agents offers real progress instead. During a session, which is one run of an agent, every tool call streams back to the developer's application in real time through the event stream. Hannah's application can read that stream and display each call as it arrives. On a website optimization task, for instance, users would see the calls Claude makes as it runs the audit, compresses images, inlines CSS and defers scripts. They watch the work as it happens rather than waiting for a final result.